The default for `top_p`, which controls nucleus sampling in Claude's Messages API, moved from 0.999 to 0.99 on May 22, 2025. The change applied to all models and was made to increase answer quality and decrease tool errors. A request could revert it by setting the old value explicitly:

```json
"top_p": 0.999
```

The same release allowed `top_p` values between 0.95 and 1 when extended thinking was enabled.